After resuming a stored Claude Sonnet 5.5 conversation, an application might send a user message as one text block even though the first request carried it as a plain string. Earlier reasoning survives, because the Claude API's preserved-thinking check does not regard that change of form as an edit. A turn that is now divided across several messages is another tolerated case. It appears among the smaller exemptions listed in the header of `prefix_diff.py`, the Python script that compares consecutive captured request bodies.